**Q: I've used the TypeScript Agent SDK for a while and expected that enabling the sandbox would approve Bash commands for me. Why isn't that happening?**

Auto-approval is a separate switch. In the TypeScript Agent SDK's `SandboxSettings`, passed as the `sandbox` option of `query()`, the `autoAllowBashIfSandboxed` field auto-approves Bash commands when the sandbox is enabled, and it defaults to `false`. That `false` default requires Agent SDK v0.3.324 or later, so check which SDK release you have installed before relying on it. To get auto-approval, set the field explicitly alongside `enabled`:

```typescript
options: {
  sandbox: {
    enabled: true,
    autoAllowBashIfSandboxed: true
  }
}
```